**Reading tunnels and detecting the last page**

A client parsing a tunnel list from the Claude API needs two things: the tunnels and a signal of whether more remain. `GET /v1/tunnels` (List Tunnels) puts the first in `data`, an array whose items have the type `BetaTunnel`. The second is `next_page`, which holds a cursor string while another page exists and is null at the end. Both belong to the research-preview Tunnels API, which needs `anthropic-beta: mcp-tunnels-2026-06-22` and can change with no deprecation period.